**The `/artifacts` command**

`/artifacts` is the Claude Code command that lists your artifacts, the live web pages that sessions publish to claude.ai on Pro, Max, Ultra, Team, and Enterprise plans. The list covers two groups: artifacts you own and artifacts that have been shared with you. Those from the session you're currently in appear at the top, under the heading **This session**.